A legal team that needs to get through contracts, litigation prep, or regulatory material more quickly can have a model condense those documents and surface the information that matters. Legal summarization with Claude serves this purpose, saving time in review and research. To see how such a workflow looks in practice, a developer should look for the Claude Cookbook's summarization recipe, where legal summarization with Claude is demonstrated by example.